A scheduled task in Claude Cowork may sit waiting for your reply, or complete without using a connector tool, when that tool's permission is "Always ask." You can exempt a single task so that it uses the tool unprompted. Find the task under "Scheduled" in the left sidebar, on the web or in Claude Desktop, and edit it so its approval mode is Manual. When Claude then asks about the tool, the answer to select is "Allow for all scheduled runs."